**`platform: generic` and its runtime requirement**

`platform: generic` in `cma-values.yaml` covers any Kubernetes cluster that is not GKE, Amazon EKS or AKS when self-hosting Claude Managed Agents. Such a cluster has to provide a RuntimeClass for gVisor or another sandboxed runtime, and the values file carries its name:

```yaml
platform: generic
runtimeClass:
  name: <your-runtimeclass-name>
```

Where nodes can run neither gVisor nor Kata, whether on a generic, EKS or AKS cluster, `runc` is available as a fallback. Isolation is weaker with it, because each sandbox shares the kernel of its node.